The Admin role on Claude Team and Enterprise plans can invite new members, remove members and cancel invitations. Owners and the Primary Owner hold these three membership permissions as well. The User role has none of them. Inviting or removing Admins and Owners is a separate permission, which Admins do not have.